**Decision Guide: Someone Else's Site or Your Own in Copy Any Design**

WeInc's Copy Any Design plugin for Claude rebuilds a website design for a user's business. What happens to the words and pictures depends on whose site is being used as the starting point.

**If the site belongs to someone else,** expect the design and nothing more. WeInc's listing says that the sections, grid, spacing, type, colours, corners, shadows and phone layout are reproduced, and that your name and words go into them. WeInc states that it never takes the other site's words, photos, logos or names, and that the same holds for its sign-in or payment forms and its tracking code. Every page, the company says, is checked before it is saved. A fitting request from WeInc's examples is "Copy this website's design for my bakery".

**If the site is yours,** ask Claude to "Rebuild my website on WeInc". Your own words and pictures are kept in this case, on one condition: WeInc must first confirm that the site belongs to you.

**If you have an image of a design,** the listed request is "Screenshot to website".

**If the result has drifted from the design you shared,** WeInc's examples offer "Make it closer to the original".

**If you want your pictures on the new site,** say "Use my own photos".